**Q: If the privacy-legal reg-gap-analysis skill finds nothing to fix, I assume there's nothing to save. Right?**

That assumption is mistaken. The reg-gap-analysis skill, in the privacy-legal plugin of Anthropic's claude-for-legal repository, tells Claude to save a dated document at the end, and it says that even a "no gaps" result gets documented.

That document comes after a workflow of five steps:

1. Scope the regulation.
2. Extract its requirements.
3. Diff those requirements against the company's current state.
4. Prioritize the gaps.
5. Write the remediation plan.

A run in which the company turns out to meet every requirement still ends with a dated record, as does a run that finds gaps to close.